Before a PHP page displays Claude's reply, it can check whether the request was declined and, if so, show the reason. The Anthropic PHP SDK signals this on the returned message: the stop reason is the string `'refusal'`, and structured information about it arrives alongside.

```php
$refused = $message->stopReason === 'refusal';

if ($refused && $message->stopDetails !== null) {
    echo $message->stopDetails->explanation;
}
```

`stopReason` is the flag and `stopDetails` is the structured part. The `!== null` guard belongs in front of every read of `stopDetails`.